**Added plugins execute, so guard the credential that adds them**

Plugins are more than configuration entries. When one joins a Claude Tag Bundle, the Bundle's sessions in Slack run that plugin's hooks and MCP servers. Whoever can add a plugin can therefore get code running in those sessions. Through the beta Claude Tag API, which is for Claude Enterprise organizations only, that power comes with any Enterprise Admin API key scoped with `write:claude_tag`, and the advised protection is keeping such keys in few hands.